# Worked Example: Growing a PDF Agent Skill

This example builds an Agent Skill, a set of instructions that Claude discovers and loads when relevant, for PDF work in Python.

**Step 1: one file.** A basic Skill needs only `pdf/SKILL.md`, with YAML frontmatter between `---` lines and a markdown body. The name `pdf-processing` is a noun phrase, an acceptable alternative to gerund names, as are `spreadsheet-analysis` and action-oriented names like `process-pdfs` or `analyze-spreadsheets`. The description lists capabilities and then adds a "Use when" clause of triggers.

````markdown
---
name: pdf-processing
description: Extract text and tables from PDF files, fill forms, merge documents. Use when working with PDF files or when the user mentions PDFs, forms, or document extraction.
---

## Quick Start

```python
from pypdf import PdfReader, PdfWriter

reader = PdfReader("document.pdf")
print(f"Pages: {len(reader.pages)}")
```
````

**Step 2: watch the length.** Form-filling steps and advanced examples accumulate. The body performs best under 500 lines, so as it approaches that count, the extra material moves into `pdf/forms.md` and `pdf/reference.md`.

**Step 3: point to the new files.** The body gains relative-path references, and Claude opens each file only when the task requires it:

```markdown
For advanced features, JavaScript libraries, and detailed examples, see ./reference.md.
If you need to fill out a PDF form, read ./forms.md and follow its instructions.
```

**Step 4: round out the directory.** An `examples.md` file of usage examples can join the other on-demand files. A `scripts/` folder can hold `analyze_form.py`, `fill_form.py` and `validate.py`. `SKILL.md` loads when the Skill is triggered, while a utility such as `analyze_form.py` gets run and is not loaded.